**Who did Anthropic actually talk to for its Zapier story about Claude Cowork?**

Three people, each from a different team. Anthropic's customer Q&A, titled "How Zapier's marketing and engineering teams use Claude Cowork to delegate real work," interviews Joe Stych, Head of Product Marketing; Larisa Cavallaro, AI Automation Engineer; and Matt Brown, Senior Manager of Influencer Marketing. When Cowork launched, their three teams at Zapier picked it up quickly and pushed it in very different directions, and the interview asks what those workflows look like in practice. The published conversation was edited for length and clarity.